**`options.RequireHttpsMetadata` in a C# MCP server**

`RequireHttpsMetadata` is the `AddJwtBearer` option to turn off when a C# Model Context Protocol (MCP) server must use a local authorization server on plain HTTP. Without the change, ASP.NET Core's JWT (JSON Web Token) bearer authentication downloads authorization server metadata over HTTPS only, and any other URL makes requests fail with a `500`. Set the option to `false` only in development.

```csharp
.AddJwtBearer(options =>
{
    options.RequireHttpsMetadata = false; // development only
})
```